One way to connect Claude to a support workflow leaves the triggering to the ticket system. Your routing service exposes a public endpoint, the support ticket system sends a webhook event, and the service responds by classifying the ticket's intent and routing it. In return for exposing that endpoint, you get the more web-scalable of the two designs, the other being scheduled pulling of the latest tickets. The webhook-driven arrangement goes by the name push-based integration.